Answering a tool call or stopping the agent only makes sense once an agent turn exists, and a Claude Managed Agents session that is still being created has none. For that reason the create request refuses the tool-result events `user.tool_result`, `user.custom_tool_result` and `user.tool_confirmation`. It likewise refuses `user.interrupt`, which would have nothing to halt. All four are rejected when they appear in the request's `initial_events` list.